# How to lint browser tool results before sending them (TypeScript)

One `browser_toolset_20260801` entry in a Messages API request declares 31 member tools for Claude's browser use tool. Your executor, the application code that runs each call, answers with a `tool_result`. A lint step catches malformed successful results early.

```typescript
const IMAGE = new Set(["screenshot", "zoom"]);
const TABS = new Set(["new_tab", "list_tabs", "switch_tab", "close_tab"]);
const ALLOWED = new Set(["text", "image", "browser_state"]);

function lint(member: string, types: string[]): string | null {
  if (types.some((t) => !ALLOWED.has(t))) return "unsupported block type";
  if (TABS.has(member)) {
    return types.length === 1 && types[0] === "browser_state"
      ? null
      : "expected exactly one browser_state block";
  }
  const needed = IMAGE.has(member) ? "image" : "text";
  return types.includes(needed) ? null : `missing ${needed} block`;
}
```

1. **Limit the block types.** Only `text`, `image`, and `browser_state` may appear.
2. **Handle tab management strictly.** Those four members return a single `browser_state` block and nothing more.
3. **Require the main block.** `screenshot` and `zoom` need an image. All remaining members need text, either their output or an acknowledgment like `Clicked element ref_2.`
4. **Let extra images through.** Outside tab management, a result may also include an `image`, usually a screenshot taken after the action, which spares Claude a separate `screenshot` call.

Lint the incoming side too. A call's `input` consists of exactly that member's listed parameters, and an omitted optional `tab_id` means the active tab. The API tells Claude each member's input bounds and output conventions without enforcing them, so validate inputs, check coordinates against your viewport, and apply the conventions yourself. The API doesn't filter URLs either.

Four members are absent until you enable them: `javascript_exec`, `file_upload`, `read_console`, and `read_network`. Leave the first two off unless a task needs them.